Ravi's script fetches a batch of Claude for Government admin events and then guesses where the next batch begins by reading the timestamp of the final record. He would rather have the server tell him where to resume.

The Claude for Government Compliance API, the read-only audit event feed, does so with opaque cursors, which are values that a client passes back as received. Each response includes `first_id` and `last_id`. To continue from where a page left off, Ravi sends the previous response's `last_id` as `after_id`:

```http
GET https://<claude-for-government-host>/gateway-api/v1/compliance/activities?after_id=<last_id>
x-api-key: <your-compliance-api-key>
```

To page in the other direction, he sends the previous response's `first_id` as `before_id`. The two parameters cannot be combined, so each request carries `after_id` or `before_id` and never both.